**Q: I'm new to this and inherited a ticket classifier. It sorts messages into billing, bug or other by writing the start of Claude's answer for it. We're moving to a Claude 4.6 model, so what replaces that trick?**

Your classifier uses prefill, a partial assistant message that Claude continues from. On the last assistant turn, Claude 4.6 and later models and Claude Mythos Preview return a 400 error for it. Classification has two replacements.

The first is a tool with an enum field, meaning a field restricted to a fixed list of values. List your valid labels there: billing, bug and other. The second is structured outputs, the Claude API feature designed to make a response follow a given schema. Either one suits a task with a known set of labels.